**Diagnosing a Claude skill from user behavior**

Users who switch a skill on by hand, or ask support when to use it, point to undertriggering, as does a skill that stays unloaded when it is needed. Users who turn a skill off or are confused about its purpose point to overtriggering, which also shows up as loading on irrelevant queries. Failed API calls, inconsistent results and outputs that users must correct are execution issues. All three categories are grounds for revision in Anthropic's Complete Guide to Building Skills for Claude, which describes skills as living documents.